**Who is the Anthropic and Accenture pilot-to-production guide meant for, and where does its advice come from?**

Anthropic worked with Accenture to put together "Deploying AI from pilot to production" as a practical blueprint for CIOs and technical leaders who need to move AI programs from pilot into production. Anthropic names two bodies of experience behind it. One is what Anthropic observed in enterprise deployments built on Claude. The other is what Accenture saw in the implementations it guided across industries and geographies. Anthropic introduced the guide in an article dated September 14, 2026.